Five recurring Zoom Phone integration failures have checklists gathered in one file. They are a silent Smart Embed event listener, 401/403 responses from the API after a successful OAuth flow, fields absent once a migration is done, unreliable URI launches, and a call handling API patch that does not succeed. The file is `skills/phone/troubleshooting/common-issues.md`, titled "Zoom Phone Common Issues". It ships with the Zoom Plugin, a partner-built plugin for Claude found in the GitHub repository anthropics/knowledge-work-plugins.